**An undefined stream in the Zoom Video SDK for Web**

An undefined `stream` variable is what a Zoom Video SDK for Web app gets when it asks for the media stream before it has finished joining the session. The fix is to await the join first and request the stream afterwards. Among errors with this SDK, the Zoom plugin's video-sdk skill in Anthropic's knowledge-work-plugins repository ranks this one as the #1 mistake: a premature call to `client.getMediaStream()`.

```javascript
await client.join(topic, signature, userName);
stream = client.getMediaStream();
```